**"Update the server certificate": first match wins**

"Update the server certificate" is the step that follows restoring a backup of `data/` for a Claude Enterprise MCP tunnel on Docker Compose. It lists cases in priority order, and you stop at the first that fits. If you use your own server certificate, copy in the current one. Otherwise, an added host copies the certificate from the first host. What remains is the first host, which renews from the deployment directory:

```bash
docker compose run --rm -T setup renew-cert --output=dir:/data --renew-before=720h
```